Halfway down a list of stopped commands, a database administrator realizes that he just approved the wrong one. It targets a table he meant to keep, and he hasn't closed the dialog yet.

He is on the **Recently blocked** tab of Claude Code's `/permissions` dialog in the terminal, which shows actions stopped by auto mode, the mode in which a classifier reviews tool calls instead of showing routine prompts. Pressing `Esc` is what closes the dialog and applies approvals, so he can still undo his choice:

- To take back one approval, he presses `Enter` on that row before pressing `Esc`. This works whether he approved it with `Enter` (approve for later) or with `r` (approve and retry).
- To close the dialog and discard all of his approvals, he presses `Ctrl+C` twice.